To recognize a particular failure when signing out a Claude Enterprise member through the beta Admin API request `POST /v1/organizations/users/{user_id}/sign_out`, look inside the standard Claude API error body. The `error` object has a `type`, a `message`, and a `details` object:

```json
{"type": "error", "error": {"type": "invalid_request_error", "message": "...", "details": {"error_code": "cannot_sign_out_primary_owner"}}, "request_id": "req_018EeWyXxfu5pfWkrYcMdjWG"}
```

Here the code shows that the target was the primary owner. The path to read for such codes is `error.details.error_code`.